**Mid-conversation tool changes: checking the model first**

Mid-conversation tool changes, the Claude API beta that adds and removes tools between turns, runs on a specific set of models. Among Sonnet models, Claude Sonnet 5.5 and Claude Sonnet 5.6 qualify and Claude Sonnet 5 does not. Claude Haiku 5.5 is supported. So are Claude Opus 4.8, Claude Opus 5, Claude Opus 5.5 and Claude Opus 5.6; Claude Fable 5, Claude Fable 5.1 and Claude Fable 5.2; and Claude Mythos 5, Claude Mythos 5.1 and Claude Mythos 5.2. Requests also need the header `inline-tools-2026-09-15` or `mid-conversation-tool-changes-2026-07-01`.